**Do beta features like thinking titles fall outside zero data retention? I figured anything in beta would.**

Not this one. Thinking titles, the short status lines that Claude streams while reasoning, are in beta and are also eligible for zero data retention (ZDR). The eligibility covers `/v1/messages` requests with `display: "titles"`, which are sent with the `thinking-display-titles-2026-12-01` beta header.

One qualifier applies: ZDR restrictions exist for Covered Models, so check whether the model you call is in that group. Keep ZDR separate from HIPAA in your planning, since titles are eligible for the first and not eligible for the second.